**`PushNotification` output in the Claude Agent SDK for TypeScript**

`PushNotification` returns delivery details in `PushNotificationOutput`. The string `message` is the only required field. The optional booleans `pushSent` and `localSent` state whether a push or a local notification was sent, and `sentAt` is an optional string. The optional `disabledReason` explains why delivery was skipped and takes one of three values: `"config_off"`, `"user_present"` or `"no_transport"`.

```typescript
type PushNotificationOutput = {
  message: string;
  pushSent?: boolean;
  localSent?: boolean;
  disabledReason?: "config_off" | "user_present" | "no_transport";
  sentAt?: string;
};
```